A developer sending documents to Claude faces practical questions: which files and search results to include, how many tokens they use, and whether they fit in Claude's context window. A long PDF alone can take many tokens of that limited space. Claude Academy answers these questions in its course on giving Claude the right context, whose lessons use the Messages API and Python code.